An engineer at a screenwriting-software company wants Claude to finish long scripts that get cut off partway. Before she builds on the capability, her product lead asks two questions: how mature is it, and which terms cover it?

The capability is Resumable Messages on the Claude API, which pauses a long response and finishes it in a later request through a resumption token. It is in beta, so requests carry this header:

```
anthropic-beta: resumption-2026-10-08
```

For the second question, she can report that Resumable Messages is provided under the company's agreement with Anthropic, such as the Commercial Terms of Service, together with the Beta Services section of the Service Specific Terms. If she uses an Anthropic SDK's auto-resume helper, such as `BetaAutoResumeMiddleware` in Python with `client.beta.messages`, the SDK sends the beta header for her.